An amateur astronomy society's image-stacking agent issues hundreds of small commands a night. Approving all of them is impossible, and approving none feels reckless. Claude Managed Agents (beta) has a middle option, the `auto` permission policy, set as `"permission_policy": {"type": "auto"}`. Its verdict attaches to the individual call rather than to the tool. Before the call runs, the server considers the tool, the input, what the agent called earlier and your intent, meaning what you asked for. A call it finds safe is allowed, a high-risk one is denied, and one it cannot determine waits for your approval. Two uses of the same tool may end differently.

Nobody reviews the calls that the server allows, and their effects might not be reversible. If a society member must look before a given tool touches the only copy of a night's exposures, that tool needs `always_ask`.